**For Zoom Chatbot API forms, my understanding is: send the card, catch a webhook, check the data, reply. Correct?**

That matches the pattern in the team-chat skill of the partner-built Zoom plugin, a Claude plugin in the GitHub repository anthropics/knowledge-work-plugins. Its form-submissions example lists three steps:

1. Send a card with form fields.
2. Receive the `chat_message.submit` webhook.
3. Validate the inputs and respond with an updated card or a confirmation message.

Checking the data and replying are grouped together as the third step. The reply can take either of two forms, an updated card or a confirmation message, and the webhook that carries the submission is named `chat_message.submit`.